Where the Compliance API's Security posture results endpoint returns it, `attested_by` contains the user ID of the person who attested to a control, that is, who recorded a statement about it on the claude.ai Security posture page. It also covers attestations made before you had access. A key reads it with `read:org_audit`, or with `read:compliance_org_data` and `read:compliance_user_data` together. The user ID is personal data, so tell attesters before collecting it.